The head of a wealth team has to tell her advisers, in a sentence or two, what they might gain from a new Claude plugin before they agree to try it. For the Conquest MCP Server, which connects Conquest's financial advice engine to Claude, the marketplace listing states the benefits plainly: "The result is faster meeting prep, more robust plans, and deeper client conversations." These three outcomes are the listing's own claims. It ties them to what the plugin lets users do in Claude: pull up a client's plan, check progress toward goals and explore strategies from Strategic Advice Manager® (SAM), Conquest's AI expert system, without context switching. When briefing her team, she can quote the three benefits and attribute them to the Conquest MCP Server listing.